`/claude-api migrate`, the `claude-api` skill's subcommand for moving code to a newer Claude model, includes cloud platform detection. It preserves model ID formats that are specific to a platform, such as the `anthropic.` prefix used on Amazon Bedrock. It also skips changes that concern features unavailable on partner-operated platforms.